**I'm new to ads that draw on a product catalog. What does meta-ads-catalog-ads check, and when would I use it?**

The meta-ads-catalog-ads skill belongs to the Meta Ads Skills - Automations.app plugin in the Claude marketplace, and it is a review step for Meta catalog ads. It looks at three things: the health of the feed, item-set eligibility, and product ID joins. Timing is part of its definition, since the review is meant to take place before dynamic creative tests. An advertiser preparing such a test would therefore run this skill first, so that the feed, the item sets and the product ID joins have been reviewed when testing begins.